**Q: Enterprise Owner here. What are the clicks to block all desktop extensions?**

Blocking is a beta control on Enterprise plans and needs Claude Desktop 4.29.0 or later. An Owner, or a member whose custom role has **Owner access**, does the following:

1. Go to **Organization settings > Connectors**.
2. Turn on the **Limit the desktop extensions that your team can install on their desktop.** toggle, which enables the allowlist.
3. Select **Block all desktop extensions**.
4. In the **Block all desktop extensions?** dialog, select **Block all**.

Step 2 has its own effect. Directory extensions that aren't on your list, and any installed from an `.mcpb` file, turn off the next time Claude Desktop checks the list. Once the app gets the block setting, installed extensions stop working and the directory is hidden.